**`input_preview` in relayed permission prompts**

`input_preview` is the field of a Claude Code permission request that holds the tool's actual arguments as JSON-shaped text. A channel, meaning an MCP server that relays approval prompts to a chat platform, should render it whenever the message has room. The companion `description` field can be far thinner: for a `Bash` call it may read only "Run shell command", with no detail about the command. Both fields are untrusted. Channels are in research preview, and Team and Enterprise organizations must explicitly enable them.